**Where to start a new plugin in claude.ai and the Claude desktop app**

*Where's the button for a new plugin? Can't find it on web or desktop.*

It's the **Add** menu on the plugins page, and the path there depends on where you're working.

In claude.ai, go to the your plugins page at claude.ai/customize/plugins/yours and select **Add**.

In the Claude desktop app, select **Customize** in the sidebar, then **Plugins**, then **Add**. The sidebar may show a **Plugins** entry instead; in that case select it directly and then select **Add**.

The menu offers **Create with Claude** and **Create a plugin**. When neither is there, plugin creation isn't available on your account.